`output_config` with a `json_schema` format turns on structured outputs for the extraction call in the Claude Cookbook's content moderation pipeline ("Content policy enforcement with Claude"), so the fields come back typed. The schema passed to the Claude API is produced by the guide's helper `build_extraction_schema(schema, derived_fields)`. It combines the extraction schema with the ruleset's derived fields, meaning the values the model judges. The user message holds an image block followed by a text prompt. In Python:

```python
response = _client().messages.create(
    model=EXTRACTOR_MODEL,
    system="You extract facts. You decide nothing about policy; report only what you observe.",
    messages=[{"role": "user", "content": [image_block, {"type": "text", "text": prompt}]}],
    output_config={"format": {"type": "json_schema",
                              "schema": build_extraction_schema(schema, derived_fields)}},
)
```